A live sports-commentary tool saw two brief network outages in one week. Its Claude API calls sailed through the first and errored during the second, which lasted longer. The team wants to know what differed.

The tool authenticates by Workload Identity Federation (WIF), so the Anthropic SDK holds a cached, short-lived access token and renews it in two stages:

* **Advisory refresh**, 120 seconds before expiry. The SDK tries a new exchange. If the token endpoint is unreachable, it keeps serving the cached token, which remains valid for roughly 90 more seconds.
* **Mandatory refresh**, 30 seconds before expiry. An exchange that fails here results in an error, because the cached token is too near expiry to be safe.

A token-endpoint outage that touches only the advisory attempt therefore goes unnoticed, while one still in progress at the 30-second mark reaches the application as an error.